**Q: What evidence lets me tell my lead our harness is fine as is for preserved thinking?**

You need two results from the same check of captured conversations. First, the slice you replayed sent thinking back on most turns. Second, none of that thinking was dropped. On Claude API models with preserved thinking, such as Claude Mythos 5.2, a thinking block is invalidated when the `system` prompt, `tools` or messages before it were edited, so zero drops carries weight only if there were blocks to check. A slice that rarely replayed thinking doesn't support the claim. When both conditions hold, "no changes recommended" is a successful outcome, and you can report it plainly.